**`ulimit` applied to the bash tool's shell process**

`ulimit` serves as an example mechanism for placing resource limits on the shell process behind the Claude API bash tool (`bash_20250124`). That process is the long-lived bash session the application keeps alive to run the commands Claude requests. The limits should cover three resources: CPU, memory and disk. `ulimit` is one option rather than a requirement, and resource limits are an addition to isolation in a container or virtual machine, not a replacement for it.